Making the pairing of a skill (procedural knowledge for using tools) and a Model Context Protocol (MCP) server portable across every client was an active goal on April 22, 2026. The intended result was that clients inherit the relevant expertise automatically, with that expertise versioned alongside the API it depends on. To get there, the MCP community was working on an extension that delivers skills directly from servers. Broad adoption, in Anthropic's stated expectation, would come as that extension stabilizes.